An epidemiologist pastes questions into an AI chat and gets confident numbers back, with nothing to show how they were reached. She ends up redoing each calculation herself, which cancels the time she hoped to save.

Claude Academy's beta course "AI Fluency for Scientists" addresses this in one of its three stated outcomes: learners practice asking for answers they can check, with the code, the assumptions and the sources shown. The other two outcomes extend what she can delegate. One is getting help with the analysis of sensitive data without sharing the data itself. The other is handing off an entire workflow and then testing whether the result can be trusted. The course is written for bench, computational and clinical scientists in the life sciences, and most of its lessons are hands-on exercises in Claude.